Whether an application reaches Claude through Microsoft Foundry, Claude Models on Google Cloud (Anthropic managed), Claude Platform on AWS, or the Claude API, it can attach remote Model Context Protocol servers to its Messages API requests. All four platforms carry this capability with beta status. The name of the feature that they share is the MCP connector.